**License of anthropics/claude-ai-mcp**

The anthropics/claude-ai-mcp repository, the GitHub communication hub for Model Context Protocol (MCP) integration in Claude.ai, has a one-line License section in its README. It states that use is subject to Anthropic's Commercial Terms of Service, and it links to those terms at https://www.anthropic.com/legal/commercial-terms.